`build_wheel.py --skip-sdist` in the claude-agent-sdk-python repository reads the pinned CLI version from `_cli_version.py` and then chains into `download_cli.py`. The repository's verify skill tests it by altering the sandbox copy of `_cli_version.py` in four ways: rewriting it to a moving tag, to single quotes or to garbage, or deleting it. In each of those cases the skill requires the build to fail before any subprocess is spawned.